Choosing where to capture unprocessed Zoom audio and video depends on the platform's level of support. The three desktop systems, Linux, Windows and macOS, have "Primary" support, whereas the two mobile systems, iOS and Android, get only "Light" support, and the Web has none natively. On all five supported platforms the work goes through the Meeting SDK or the Video SDK. These ratings come from the Raw Recording guide in the partner-built Zoom plugin of the knowledge-work-plugins repository.